**Do discounts survive a 700,000-token prompt?**

Ship surveyors use a tool that loads a vessel's entire inspection history, about 700,000 tokens, into Claude Opus 4.8. The developer's forecast assumes that savings from reused content and from deferred jobs stop somewhere partway through such a prompt.

They don't stop. Claude Mythos Preview and Claude 4.6 and later models, except Claude Haiku 5.5, include the 1M token context window at standard pricing. On those models, prompt caching and batch processing discounts apply at their standard rates across the full window.

For deferred reports, the Batch API's 50 percent discount puts Claude Opus 4.8 input at $2.50 per million tokens, so 700,000 tokens cost $1.75. For repeated live questions, reading that history from the prompt cache costs $0.50 per million tokens on Claude Opus 4.8, or $0.35. Cache read prices differ by model: Claude Opus 5.6 charges $0.20 per million.